**Source complexity entry points in `k12-lesson-differentiation`**

Anthropic's `k12-lesson-differentiation` skill, in the GitHub repository anthropics/k12-teacher-skills, adapts a lesson for students below, at and above proficiency level. Its social studies reference file gives each of these tiers an entry point. Below is Concrete/Visual: a photograph, map, artifact or heavily annotated short excerpt, with 1 source and a scaffolded analysis frame. At is Representational/Textual: a leveled text or lightly annotated primary source, with 1–2 sources and structured questions. Above is Abstract/Argumentative: full primary source(s) or a complex secondary text, with 2–3 sources and an open synthesis or argument task.